**Q: A colleague told me that even good technical controls on AI agents fall short if nobody has written clear policies. That sounds plausible to me, but is it Anthropic's position?**

A: Your colleague is right. Anthropic's "Zero Trust for AI agents" guide argues that "technical controls only enforce what governance defines." Without clear policies, the guide says, teams make inconsistent decisions on three questions: what agents can do, what data they can access, and who is accountable when something goes wrong. Governance policies, which determine when and how an organization uses AI, supply the answers that the technical controls then enforce.